**Q: I keep trying to import `InMemoryTokenStorage` from the `mcp` package for client credentials auth. Where is it?**

You define that class yourself. The MCP Python SDK's client credentials providers, `ClientCredentialsOAuthProvider` and `PrivateKeyJWTOAuthProvider`, take a `storage` object with four async methods, typed with `OAuthToken` and `OAuthClientInformationFull` from `mcp.shared.auth`:

```python
from mcp.shared.auth import OAuthClientInformationFull, OAuthToken


class InMemoryTokenStorage:
    def __init__(self) -> None:
        self.tokens: OAuthToken | None = None
        self.client_info: OAuthClientInformationFull | None = None

    async def get_tokens(self) -> OAuthToken | None:
        return self.tokens

    async def set_tokens(self, tokens: OAuthToken) -> None:
        self.tokens = tokens

    async def get_client_info(self) -> OAuthClientInformationFull | None:
        return self.client_info

    async def set_client_info(self, client_info: OAuthClientInformationFull) -> None:
        self.client_info = client_info
```

Pass an instance as `storage=InMemoryTokenStorage()` when you construct either provider. One pair of methods reads and writes the tokens, and the other pair reads and writes the client information.